**Where do the OpenShell .proto files in the claude-quickstarts openshell-policy example come from? Were they modified for it?**

They were not modified. In the anthropics/claude-quickstarts repository, the directory `managed-agents/self-hosted-sandboxes/openshell-policy/third_party/openshell/` holds four OpenShell protocol definition files, copied unchanged from NVIDIA OpenShell. The copy was taken from that project's `proto` directory at tag `v0.1.2`, which you can compare against at <https://github.com/NVIDIA/OpenShell/tree/v0.1.2/proto>.

The four files come under the Apache License 2.0, and the license text is in a `LICENSE` file in that same `third_party/openshell/` directory. For context, openshell-policy is a reference for putting a signed ceiling on the network access of Claude Managed Agents sessions whose tools run in NVIDIA OpenShell sandboxes.